Claude Haiku 5.5 is estimated by Anthropic at about $61.75 USD for a job of 1,000 sublease agreements with 300,000 characters in each. The calculation uses the model's long-prompt prices, which apply to prompts over 100,000 tokens. At $0.50 per million, 108,000 input tokens per agreement adds up to $54. At $2.50 per million, 3,100 output tokens per summary (a count that includes thinking) adds up to $7.75. Actual cost might differ, since output length depends on the document and shifts from run to run.